"Everything is installed, so how do I actually get a call to appear on the page, and how do I end it?" asks Kwame, who is building a web portal for music lessons.

With the web Zoom Video SDK UI Toolkit (Zoom's pre-built video chat components), he needs a container element and a config object. The container is a DOM element such as `<div id="sessionContainer"></div>`. The config holds `videoSDKJWT` (the JWT token), `sessionName`, `userName`, `sessionPasscode` and `featuresOptions` (the component toggles). He passes both to `joinSession`:

```javascript
const config = {
  videoSDKJWT: "your-jwt-token",
  sessionName: "SessionA",
  userName: "UserA",
  sessionPasscode: "abc123",
  featuresOptions: {
    video: true,
    audio: true,
    leave: true,
  },
};

const sessionContainer = document.getElementById("sessionContainer");
uitoolkit.joinSession(sessionContainer, config);
```

Ending the session takes only the container:

```javascript
uitoolkit.closeSession(sessionContainer);
```

Both calls follow the Zoom plugin's reference in Anthropic's knowledge-work-plugins repository.